**How should I test that our downgrade path from Claude Fable 5.1 doesn't damage preserved thinking? The downgraded request itself passes.**

A passing downgrade request proves little. Preserved thinking's prefix check verifies that the history before a replayed `thinking` block is unchanged. When an edit to that history accompanies a downgrade to an older model, the edit is reported only on the next Claude Fable 5.1 turn.

Your test therefore needs the full round trip: a Claude Fable 5.1 turn, the older model's turn, then a return to Claude Fable 5.1. Inspect the last request. If a break shows up there, trace it back to what changed at the downgrade, such as a fallback banner or a re-rendered tool list that persisted, or thinking stripped on the switch.